To close a month, Claude needs to know which data the connected ledger can provide. Bills, invoices and a bank-transaction queue, alongside the P&L (profit and loss statement), are what Xero offers, and the file `xero-reconcile.md` maps them. A P&L plus a transaction list is what QuickBooks offers, with the mapping kept in `quickbooks-reconcile.md`. Both files belong to month-end-prep, the closing skill in Anthropic's Small Business plugin.